**Q: My Outcomes grader passes everything on the first try. What's wrong?**

Check whether your rubric makes the grader produce evidence. With Outcomes in Claude Managed Agents (beta), the grader is the agent that checks the writer agent's artifact against your rubric, and without an evidence requirement it approves whatever it is shown.

A Claude Cookbook example published May 3, 2026 shows what evidence looks like. Grading a research brief, the grader fetched each cited URL, looked for the quoted string on the page, and checked that the quote supported the claim. The rubric also drew checkable lines, such as "a $/kW figure or a % of operating cost" and "the SEC filing itself, not a press release." Those two lines caused the rejections in that run.